The stand-in tool `run_tests` runs no real tests in Anthropic's async tool loop example for the Claude Messages API. It sleeps for 10 seconds and returns a fixed summary, and the program sends no progress updates. The Python version sleeps by waiting on `stop`, a `threading.Event`, so setting that event makes the run raise a `RuntimeError`.

```python
stop = threading.Event()


def run_tests(package: str) -> str:
    if stop.wait(timeout=10):
        raise RuntimeError("The test run was stopped.")
    # Real output is untrusted: escape its angle brackets.
    return f"{package}: 227 passed, 1 failed (test_login)"
```